**"Vendor risk" as a line item in an AIA: fine or not?**

Not fine, according to the aia-generation skill, which drafts AI impact assessments (AIAs) in the ai-governance-legal plugin of Anthropic's claude-for-legal repository. It calls "Vendor risk" circular, since the label only restates that a vendor is involved. The skill's illustrative better entry points to a specific contract problem: the vendor's terms permit training on API inputs by default, so customer support messages may be used to train the model unless the opt-out is confirmed in the agreement. Written that way, the risk identifies the term at issue, the data exposed, and the condition that would remove the exposure.